Prepaid usage credits left on an individual Claude account are not lost when that account's organization is turned into a Team organization with the same organization ID. Whatever prepaid credits the individual account holds are refunded to the user. The process that triggers this refund is the in-place upgrade to the Claude Team plan.